**I'm new to color palettes. For Desert Rose in Anthropic's theme-factory skill, my guess is that Sand goes behind everything and the burgundy is the dark shade that stands out against it. Is that the intent?**

Yes, that matches how the theme file assigns them. The Desert Rose theme, defined in `skills/theme-factory/themes/desert-rose.md` in the anthropics/skills repository, gives Sand (`#e8d5c4`) the role of "warm neutral backgrounds." Deep Burgundy (`#5d2e46`) is listed for "rich dark contrast." So Sand is the background color, and Deep Burgundy is the palette's dark color for contrast.